**`dict[int, str]` as a per-block accumulator (Anthropic Python SDK)**

`dict[int, str]` is the type of `tool_inputs`, which maps each content block's `event.index` to its accumulated JSON string. Entries are created only for `tool_use` blocks, grow only from `input_json_delta` fragments, and are parsed only when a tracked block stops. Here `tools` and `messages` are defined earlier.

```python
tool_inputs: dict[int, str] = {}

with client.messages.stream(
    model="claude-opus-5-6", max_tokens=1024, tools=tools, messages=messages
) as stream:
    for event in stream:
        match event.type:
            case "content_block_start" if event.content_block.type == "tool_use":
                tool_inputs[event.index] = ""
            case "content_block_delta" if event.delta.type == "input_json_delta":
                tool_inputs[event.index] += event.delta.partial_json
            case "content_block_stop" if event.index in tool_inputs:
                raw_input = tool_inputs[event.index]
                try:
                    parsed = json.loads(raw_input)
                except json.JSONDecodeError:
                    print(f"Invalid tool input: {raw_input}")
                else:
                    print(f"Tool input: {parsed}")
```